**Our team mostly studies whole markets rather than individual firms. What does the Speeda connector for Claude have on the industry and insight side?**

Six of the Speeda connector's listed tools serve industry research, reports and insights. For industries, there are `get_industry`, `get_industry_report` and `get_industry_segments`. For insights, `fetch_insights` and `fetch_single_insight` are available, the second named for retrieving one insight at a time. The sixth, `fetch_single_report`, is named for fetching an individual report. These tools line up with what the Speeda listing in Claude's marketplace describes as analyst-written industry and trend reports and expert insights, part of Speeda's business intelligence on companies, industries and markets.